An increase of about 75 percent in code insert rate was reported in Anthropic's Sourcegraph case study. Users of Cody, the AI coding assistant from Sourcegraph, were taking almost twice as much suggested code and putting it straight into their files, and the case study read this as a sign of higher code quality. Sourcegraph saw the rise after it made Claude 3 Sonnet the default model for Cody Free users.